A walk, in Anthropic's Compliance API, is one pass through the pages of a result. On the local session messages endpoint, a walk has a deadline: its `page` tokens expire 24 hours after the walk's first page. A client must finish or resume within that window. Once it has passed, the way forward is to restart by sending the request without the `page` parameter.